The scopes `openid email` in Sign in with Claude, a beta feature of Claude Platform, request the user's identity and email address. They go in the authorization URL's `scope` parameter. On the approval page at `auth.claude.com`, the user sees them listed as **Confirm your identity** and **Share your email address**. Adding the `profile` scope gets the user's name as well. For these scopes, the approval page doesn't ask for an organization.